**I only edited one tool result midway through a long conversation while converting async calls. The rest of my cache should survive, right?**

Only the part before the edit escapes invalidation. In the Claude Messages API, editing `messages` to turn async tool calls into ordinary calls invalidates the prompt cache from the first edited message on, including later messages you never touched. Removing the wait tool from `tools` costs more: it invalidates the cache from the start.

The cache isn't the only thing affected. If Claude's responses in the conversation have thinking blocks, the same edits can also fail the prefix check that applies to those blocks, so account for that before rewriting such a history.